An IT generalist at a publishing house is adding a remote MCP server to Claude Desktop for all editors. The usual path has him registering an OAuth client of his own, and he would rather avoid creating and maintaining one.

Claude Desktop v1.32885.1 (2026-08-18) added an alternative: `managedMcpServers[].oauth` gained the `mode` value `hosted`. In this mode the app signs in to that MCP server with an Anthropic-hosted client identity, and Anthropic vouches for the client on each token request, instead of the app using a client he registers himself.

He sets `mode` to `hosted` for that server and lists the issuer URL or URLs in `authorizationServer`; sign-in is pinned to exactly those. Two conditions apply. The mode requires the Claude.ai sign-in, and it is available only once the hosted signer is enabled for his organization.